# Support ticket: "My PHP app will not pick up SDK 1.0.0 for Claude API version 2026-10-21"

**Customer writes:** Our PHP storefront calls Claude through `anthropic-ai/sdk`. I ran `composer update` twice, and the package is still below 1.0.0. A colleague on C# says the right version is 13.0.0. Which number do I want, and why does Composer ignore me?

**Reply:** You want 1.0.0. Each Anthropic SDK has its own first release on API version `2026-10-21`, and your colleague's number is correct for C# only:

- PHP `anthropic-ai/sdk`: 1.0.0
- TypeScript `@anthropic-ai/sdk`: 1.0.0
- Java `com.anthropic:anthropic-java`: 3.0.0
- C# `Anthropic`: 13.0.0

Composer is respecting your version constraint, the range of releases that your project currently allows. On its own, `composer update` picks only from inside that range. Use this command to upgrade:

```bash
composer require "anthropic-ai/sdk"
```

**Customer writes:** That installed 1.0.0. Is there a faster way through the code changes from `2023-06-01` than editing by hand?

**Reply:** The easiest way to upgrade your code is this command:

```text
/claude-api api-version
```

Test the storefront against `2026-10-21` before you release, and ship the package upgrade with the code fixes.

**Customer writes:** We also have a cron job that uses plain cURL against `https://api.anthropic.com/v1/messages`. Does the PHP upgrade cover it?

**Reply:** It does not, since that job uses no SDK. Give it `-H "anthropic-version: 2026-10-21"` alongside its `x-api-key` and `content-type` headers. One exception applies to both callers: any call to a model numbered 4.6 or lower on Amazon Bedrock keeps its current API version until it moves to a Claude 4.7 or later model.